Rendering several video streams inside a browser is CPU-heavy, so a team embedding Zoom meetings with the Meeting SDK for web should set performance expectations realistically. It should also keep additional DOM and layout work away from the area around the meeting container. Both points appear under "General Levers" in the Meeting SDK web performance and CPU reference of the partner-built Zoom plugin, published in the GitHub repository anthropics/knowledge-work-plugins.